**Finding the specific error code after a failed issuer registration**

Code that handles failures when adding a trusted OIDC issuer through the Claude API can identify an endpoint-specific error by name from the response body. For `POST /v1/organizations/federation_issuers`, the Create Federation Issuer call used in workload identity federation, the handler starts at the body's `error`, goes into `details`, and reads the code there, for instance `sandbox_egress_restricted` on a 403 response. Written as a full path, the field is `error.details.error_code`.